A team that wants to say what a correct result looks like for its own work can express that as test cases, and its own repositories are the recommended place to find them. Such test cases are called evals in "The path to an AI-native SDLC," Anthropic's article on starting an AI-native software development lifecycle. The article places this work within its first step, agreeing on overall targets, ahead of finding a bottleneck and fixing it.